At 600-900 words, Risk Assessment has the smallest word target in an initiation report, followed by Products & Services at 700-1,000. Four parts share the 800-1,200 range: Valuation Methodology, Growth Drivers, Company Description and Investment Thesis. Management Bios total 1,000-1,400 words, from 300-400 for each of 3-4 executives, and Financial Analysis takes 1,200-1,800. The two longest, Scenario Analysis (1,500-2,000) and Projection Assumptions (2,000-3,000), are the ones flagged critical in the quality checklist of the initiating-coverage skill from Anthropic's anthropics/financial-services repository.